A new hire finishes a Claude Academy course after joining your organization, but it is missing from your report. If the course was first added in a different organization, finishing it later doesn't make it appear. If it was first added on a personal Claude account, it shows up once the learner moves it to your organization, with its original dates preserved. Both outcomes follow from how Org reports includes only courses that count toward your organization.